`POST https://api.anthropic.com/v1/sessions` starts a session in Claude Managed Agents (beta `managed-agents-2026-04-01`). The example body identifies an existing agent through `agent`, identifies an environment through `environment_id`, and sets `async_tools` to `{"type": "enabled"}`. The response carries the new session's `id`, for example `sesn_abc123`.

```bash
curl -X POST https://api.anthropic.com/v1/sessions \
  -H "Content-Type: application/json" \
  -H "x-api-key: $ANTHROPIC_API_KEY" \
  -H "anthropic-version: 2026-10-21" \
  -H "anthropic-beta: managed-agents-2026-04-01" \
  -d '{
    "agent": { "type": "agent", "id": "agent_abc123", "version": 1 },
    "environment_id": "env_abc123",
    "async_tools": { "type": "enabled" }
  }'
# -> { "id": "sesn_abc123", ... }
```